Fernando Moyo coordinates several Claude Code sessions that pass notes to each other. Twice a note never arrived: once it was very long, and once it came at the end of a quick run of messages. Both times nothing warned him.

Claude Code fixed these two cases of silent loss in `SendMessage`, the tool for messaging between sessions. Version 2.1.235 made it refuse, up front, any message too large for cross-session delivery, where earlier such a message was silently dropped. Version 2.1.236 made it refuse further messages to a session up front once a rapid burst would exceed what that session's inbox accepts; before, they were reported as sent while being dropped.

With 2.1.236 installed, Fernando's sending session gets a refusal in both situations, so it knows the message did not go through.